A vendor sells Claude API access to a screenwriting-software company. Its gateway adds the buyer's ID on most routes but not all, so long plotting conversations alternate between labeled and unlabeled turns.

The ID is for a `passthrough` user profile, the kind used for a company that buys API access from you. Switching between it and another ID, or none, in either direction, has three effects:

- The API can drop earlier thinking blocks, so the answer comes without that reasoning.
- Token counts can leave those blocks out.
- Continuing a message thread returns `404`.

Send the same ID on every request in the conversation, including token counting. With the Python SDK:

```python
message = client.messages.create(
    model="claude-opus-5-6",
    max_tokens=1024,
    messages=[{"role": "user", "content": "Revise act two"}],
    user_profile_id=profile_id,
)
```